`deployments/` is where an `ant apply` project (`ant` CLI 1.30.0 or later) keeps Claude API deployments as Markdown. Frontmatter supplies the request body, and the prose becomes the message that starts each session. In `deployments/nightly.md` below, `agent` is sent as `{type: agent, id, version}` and `environment_id` is sent as the environment's ID.

```markdown
---
name: Nightly review
agent: ../agents/reviewer.md
environment_id: ../environments/cloud.yaml
resources:
  - path: ../memory_stores/review-notes.yaml
    access: read_write
schedule:
  type: cron
  expression: "0 3 * * *"
  timezone: America/Los_Angeles
---

Review any open pull requests. Start with the oldest.
```